Prompts that live through several Claude model generations collect wording meant for models that the application no longer calls, because each generation reacts to instructions in its own way. The remedy is a prompt audit against the current model, done now and again whenever the model is switched. Anthropic classes the audit among the levers that lower cost with no loss of quality.